# How to Build a Version `0x01` Leaf Entry in Python

Verifying an Access Transparency event against the transparency log (beta, Claude Compliance API) starts with rebuilding its leaf entry. An entry is a single schema-version byte followed by RFC 8785 canonical JSON of that version's fields, copied from the event as the Activity Feed serves it. Each version fixes its field set and marks every field as required or optional. Version `0x01` has 11 fields, all required.

In this Python code, `canonicalize` is your own RFC 8785 function, returning UTF-8 bytes with sorted keys, no insignificant whitespace, and minimal escaping.

```python
import hashlib

SCALARS = ("id", "type", "created_at", "accessed_at", "organization_id",
           "organization_uuid", "workspace_id", "accessor_department",
           "reason_code")

def entry_v1(event, canonicalize):
    leaf = {k: event.get(k) for k in SCALARS}
    actor = event.get("actor")
    leaf["actor"] = None if actor is None else {
        "type": actor.get("type"), "email_address": None}
    rd = event.get("resource_details")
    leaf["resource_details"] = None if rd is None else {
        "type": rd.get("type"), "id": rd.get("id"), "parent": None}
    return b"\x01" + canonicalize(leaf)

def leaf_hash(entry):
    return hashlib.sha256(b"\x00" + entry).digest()

def node_hash(left, right):
    return hashlib.sha256(b"\x01" + left + right).digest()
```

1. **Collect the fields.** Nine top-level values plus `actor` and `resource_details` make the 11. `event.get(k)` yields `null` for a required field that is omitted or `null`, and keeps an empty string intact.
2. **Leave timestamps as strings.** They pass through untouched, which preserves their served fractional digits: none or six for `created_at`, and zero, three, six, or nine for `accessed_at`.
3. **Hash with the RFC 6962 prefixes.** Leaves use `0x00` and interior nodes use `0x01`.

Call `entry_v1` only for events that have no optional field as a string, and try version `0x02` for those events too. An event with a string `user_profile_id` is never rebuilt under `0x01`.